**A Bundle is already attached to one of our Slack channels outside Terraform. How do I bring that attachment under Terraform management?**

Import it. The `anthropic_beta_claude_tag_bundle_target` resource in the Anthropic Terraform provider, which represents one Bundle attached to one Slack channel or one Slack workspace, supports import of an existing Bundle Target. The import ID has two parts joined by a slash, in the form `<bundle_id>/<target_id>`. With the `terraform import` command it looks like this:

```shell
terraform import anthropic_beta_claude_tag_bundle_target.example_beta_claude_tag_bundle_target '<bundle_id>/<target_id>'
```

The first argument is the address of the resource in your configuration, here one named `example_beta_claude_tag_bundle_target`. The second, in single quotes, is the import ID, where you substitute your own values for both placeholders.